**Q: What would I actually use Reddit MCP Buddy for?**

The Claude marketplace listing for Reddit MCP Buddy, a plugin for browsing Reddit in Claude Desktop, recommends it for five kinds of work:

- market research and trend analysis
- community sentiment monitoring
- content discovery and curation
- user behavior analysis
- real-time discussion tracking

These recommendations are the listing's own, placed under the heading "Perfect for." The plugin's features behind such work include browsing any subreddit sorted by hot, new, top or rising, searching across all Reddit communities, getting full post details with comments, and analyzing user profiles with karma and post history.